Settling what is in scope, what quality must be maintained and what the baseline is comes first (Step 0) in a structured Claude API cost review. Savings are later tested in a validation loop (Step 3), and the review finishes by handing over a cost profile together with the changes (Step 4). Along the way it looks at model, effort, batching, output, loop structure, caching and request shape. The claude-api skill runs this sequence with the following command:

```
/claude-api cost-optimize
```